An operations director planning next year's tooling wants to separate what he can rely on now from what is only promised. His question about linking Workday to Claude is simple: which parts work at present, and which are still to come?

The marketplace listing for Sana from Workday, the connector that joins Claude to Workday's Sana, draws that line. It says HR and finance self-service are available today. About the future, it says the connector is built to support broader agent capabilities over time, including more specialized and multi-step work. In his plan, the director can list HR and finance self-service as available today, subject to his organization's entitlements and configuration, and treat specialized and multi-step work as something the listing says will be supported over time.